To count tokens for a Claude API request that several models might handle, run the count once per model ID, without any fallback setting. Batches must likewise go out without one. If the SDK raises an error on a client configured for client-side fallback, switch to a client that has no middleware. The field rejected in all three cases is `fallbacks`, which controls the server-side fallback beta (`server-side-fallback-2026-07-01`).